**My project came over to the new Claude Security but nothing is scanning. It never had a schedule in the old version. How do I get it going, and will it cost anything?**

A project moved from the earlier version, retired on November 23, 2026, with no active scan schedule arrived paused, so this is expected. The project's owner, or anyone with the Full role on it, can click "Resume scans", provided they have access to the repository. Resuming turns on continuous monitoring: Claude reviews all the code in the project and keeps reviewing it afterward. That work is charged at token cost, so it's an ongoing charge rather than a single scan. Claude Security is in beta on Claude Enterprise plans.